**I wrote a helper that merges back-to-back user messages and inserts a dummy user turn at the start, because the Claude Messages API rejects anything else. Do I still need it?**

Not for avoiding those errors. Anthropic loosened the turn-ordering rules of the Messages API on October 8, 2024, and both restrictions that your helper works around are gone.

First, consecutive messages with the same role, whether `user` or `assistant`, are now combined into a single message instead of producing an error. Two `user` messages in a row are treated as one. Second, the first input message is no longer required to be a `user` message, so the placeholder turn at the start is unnecessary.